An airline's tooling team is designing a table of plugin access rules with a unique key per row and a "changed by" column. Looking at the data, the front-end developer finds no identifier and no person.

In the Plugins API (Claude Enterprise only; Enterprise Admin API key), an installation setting says who can use an organization-owned plugin. It has no `id` and is addressed by the pair `(plugin_id, target)`, which makes a suitable row key:

```json
{
  "type": "plugin_installation_setting",
  "plugin_id": "plugin_01Hq3vX8kZcN2mB7pR4tY9wL",
  "target": { "type": "rbac_group", "rbac_group_id": "rbac_group_01F3xQqQzXyWvUtSrQpOnMlK" },
  "installation_preference": "available",
  "created_at": "2026-09-02T10:00:00Z",
  "updated_at": "2026-09-02T10:00:00Z"
}
```

The object supplies timestamps through `created_at` and `updated_at`, but no actor is recorded on it. Whoever made the change appears on the setting's `plugin_installation_preference_updated` activity event, so the "changed by" column has to draw on that event.